A roofing contractor's estimating assistant throws a text-decoding exception on some jobs. The cause is a drone shot saved beside the written notes, which the app tried to split into numbered lines after receiving this from `claude-opus-5-6`:

```json
{
  "command": "view",
  "path": "/memories/ridge_damage.jpg"
}
```

The call is consistent with how the Claude memory tool is presented to the model. Claude's tool description says that `view` displays image files with the extensions `.jpg`, `.jpeg`, and `.png`. Since the memory tool is client-side, the contractor's own handler receives these requests, and it should be written to expect image paths alongside directories and text files. The optional `view_range` field applies to text-file views. An image path is still subject to the rule that anything outside `/memories` is rejected.